An astronomy club's secretary runs a PHP script on her laptop that asks Claude to draft the monthly stargazing newsletter. She would like to see what each request does right in the terminal, and so far she has been dumping variables with `var_dump`.

OpenTelemetry can print the Anthropic PHP SDK's spans, its timed records of calls, to the console. Three objects nest inside one another. The exporter comes from `(new ConsoleSpanExporterFactory())->create()`, goes into a `SimpleSpanProcessor`, and that processor goes into a `TracerProvider`:

```php
use OpenTelemetry\SDK\Trace\SpanExporter\ConsoleSpanExporterFactory;
use OpenTelemetry\SDK\Trace\SpanProcessor\SimpleSpanProcessor;
use OpenTelemetry\SDK\Trace\TracerProvider;

$tracerProvider = new TracerProvider(
    new SimpleSpanProcessor((new ConsoleSpanExporterFactory())->create()),
);
```

The processor receives the result of `create()`, not the factory itself. She then registers `$tracerProvider` before the first Claude call that she wants traced.